A senior engineer has read through a library's code and concluded that a Java 8 to 17 upgrade is harmless. Her teammate wants to build and run both versions anyway.

The Eclipse Jetty trial of the code-modernization plugin for Claude Code supports the teammate. In a pilot on the `jetty-util` module, the same 946 tests gave the same results on Java 8 and 17. Building and running both still found six changes that reading the code had not predicted. Among them were a direct buffer reported as memory-mapped on 17, a bundle plugin that writes an invalid manifest and still says SUCCESS, and a build on JDK 13 to 16 that would have shipped Java 8-labelled classes that crash on Java 8. Because 25 of 56 critical rules had no test, 50 tests were added; 996 tests then ran on each version with no differences.